An identity and access management (IAM) engineer notices that colleagues keep connecting Claude to internal systems. She cannot list those connections, and she worries that an agent can reach far more than its task needs.

Opal Security uses the Claude Compliance API to show security and IAM teams how their organization uses Claude, including Model Context Protocol (MCP) server connections and API keys. Opal also tightens what Claude agents can reach by adjusting entitlements, meaning access rights, in the connected systems. The aim is to narrow over-broad access before it becomes an incident.

The Compliance API is available to Claude Enterprise plans and Claude Platform customers. Her company uses Claude Enterprise, so she asks the Primary Owner to enable the API from Organization settings > API. After an access key is created with "+Create key" under Keys, the Opal Security setup guide takes her through the connection.